A game developer named Tomás often splits off a copy of his Claude Code conversation to try a risky physics rewrite. He needs to know what the copy is called, how to reach it, and whether it touches his open files.

The confirmation that `/fork` prints answers this. Claude Code v2.1.216 shortened it to one line showing the copy's state, the name of its row in agent view (the research-preview list of background sessions), and the session ID to pass to `claude attach`. The line ended with `runs in the origin tree` only when the copy runs in the main working tree, or `edits this checkout` only when it edits the checkout he has open. Clicking the name backgrounded his current session and opened agent view in the copy's session. The line stopped restating the copy's inherited permission mode. Earlier versions printed several lines with no clickable name.